**Can Claude tell me who finished their training, if we use the Trainual plugin?**

It can, as long as your Trainual permissions let you see that information. The Trainual plugin, listed on the Claude marketplace, connects Trainual to Claude, and its listing says you can "see who's completed their training." The same connection lets you search your company's processes, policies, and role responsibilities. A manager might ask Claude what a given role is responsible for and then check which people have finished their training, all in one conversation. In each case the results follow the permissions of the Trainual user who is asking.